"Claude knows things about me. Please fix it." That is the whole message a graduate student has drafted after seeing his biographical details in a reply from Claude Pro. It gives Anthropic almost nothing to work with.

A privacy rights request about personal data in a Claude response should carry as much relevant detail as possible, because that detail helps Anthropic assess it. The student should include information such as:

- his name
- his email address
- screenshots or details of the response that shows his personal data
- the prompt used
- the URLs referenced

Before sending, he returns to the conversation, captures the reply, copies his prompt and notes any links. Anthropic will consider the specific circumstances of his request in accordance with local legal requirements, and it may decline if it has a lawful reason.